Before investigating a defect, Claude for Manufacturing needs the plant's profile and any rate, located at `profile_path` and `rates_path`. These are read after the `setup_page_first` step, which follows this command:

```
python3 -I <this skill's folder>/../../shared/scripts/plant_setup.py find
```

The command is run from the task's own folder, with an explicit rule never to `cd` into the plugin. Separately, the `## Plant context` block supplies per-system clocks, the shift boundary and the skew self-check. This setup lookup is the first instruction under the inputs of the root-cause-capa skill.